**Got a concrete example of eval criteria? Mine all read like "output is accurate."**

Claude Academy's AI Fluency for Scientists (beta) course shows an eval (a reusable pass/fail check) for an AI that reviews clinical trial documents and flags possible errors. Each flagged error was graded against seven criteria, three of which are:

- **Is the error real?** It passes when the document's own text proves it, such as two sections giving different sample sizes.
- **Does it affect the results?** It passes when correcting it would change the trial's rule for declaring success, its stated statistical power, or the width of its confidence intervals.
- **Is it a mistake, not a choice?** It passes when it looks like an oversight. It fails if the document explains the choice or a careful author could reasonably have made it deliberately.